**The agent's reading of a result is not a safeguard**

The agent's reading of a tool result shouldn't be what holds back a risky step in Claude Managed Agents (beta) with async tools, where calls are made from scripts. A result can carry text from outside your control, such as a fetched page or a ticket, so tool output is to be treated as untrusted. Put the approval on the action instead: set `always_ask` on the tool that performs it, or check the approval in your code that performs it.